Feeling ambitious, a quant researcher feeds a long list of companies to the app during a live session, and she starts hitting rate limits. Anthropic's Research Desk workshop for Claude Managed Agents runs one analyst session per ticker, so a big sweep means many sessions.

The fan-out is bounded. `analyzeMany` in `src/lib/analysis.ts` is a small worker pool over `analyzeTicker`, with a concurrency ceiling that she can set.

The workshop's fix for rate limits has two parts. She lowers `DESK_CONCURRENCY`, which defaults to 4, so that fewer analyses run at once. She also sweeps fewer tickers live. The workshop treats the full watchlist as "the take-home version", to be run after the session.